The message ID and model name of a streamed Claude Messages API response are known before any content arrives. The opening event includes a message marked `"type": "message"` and `"role": "assistant"`, but its `content` is `[]`, and neither `stop_reason` nor `stop_sequence` has a value other than `null`. That event is `message_start`, shown here for a `claude-opus-5` request:

```sse
event: message_start
data: {"type":"message_start","message":{"id":"msg_014p7gG3wDgGV9EUtLvnow3U","type":"message","role":"assistant","model":"claude-opus-5","stop_sequence":null,"usage":{"input_tokens":472,"output_tokens":2},"content":[],"stop_reason":null}}
```